**Q: My MCP server has a tool that returns a chart image. Can that come back in a tool result when I use the Anthropic PHP SDK?**

Yes. Version 1.23.0 of the Anthropic PHP SDK, released on 2026-12-18, added images in MCP (Model Context Protocol) tool results. To use it, send the `mcp-client-2026-11-21` beta header in place of earlier MCP beta headers.

Review your parsing code too. In the beta types, the items of `mcp_tool_result` content became either text blocks or image blocks. Code that assumes every item is text needs to check each item's type before handling it.